# Questions and Answers: Deciding Whether a Claude App Needs Tool Use

These answers follow tool use as taught in the Claude Academy course on Claude with Amazon Bedrock.

**My users ask about things happening right now. Which feature fits?**

Tool use. Tools give Claude a route to information in the outside world, acting as a bridge between Claude and external data sources.

**What happens if I skip it?**

Ask Claude, with no tools, "What's the weather in San Francisco, California?" It will typically say that it doesn't have access to up-to-date weather information. Tools are the fix for that kind of reply.

**Is tool use one call and one reply?**

No. Your server and Claude communicate back and forth several times. The flow has four named steps, in this sequence: initial request, tool request, data retrieval and final response.

**Who writes the answer the user reads?**

Claude does, in the final response step. By then your server has returned the external data, and Claude uses it to give a complete, informed answer to the question that started the exchange.

**Four steps sound simple. Why do people find tool use confusing?**

The logical flow and the code you write do not line up. Every step in the flow requires particular code components, and you build those components in a different order than they execute. Moving between separate parts of the implementation makes the feature seem more complex at first. Keeping the four steps in view while coding shows which piece you are working on.